**Viewing changes in a narrow terminal**

Below 110 columns, Claude Code's fullscreen layout will not show the changes pane; it prints a request for a wider terminal instead. The width limit disappears when the fullscreen layout is off, as with `CLAUDE_CODE_NO_FLICKER=0`: an inline dialog appears, listing five files around the one marked `❯`. Pressing Enter narrows the view to the selected file's hunks, a first Escape returns to the list, and another closes it with the message `Diff dialog dismissed`. Both behaviours belong to `/diff` from the `diff` mod.